# Why Claude for Outlook is stricter about models than the other Office add-ins

Claude for Outlook works with a smaller set of models than Claude for Excel, PowerPoint, and Word. It requires either a Claude Opus model at version 4.7 or later or a Claude Sonnet model at version 5 or later. Recency alone doesn't count: a newer model from another family falls outside the requirement. An organization that deploys the add-ins through a cloud provider or an LLM gateway can therefore see three apps work while Outlook fails on the same connection.

Connecting has a lower bar than Outlook does. Claude Sonnet 4.6, which Outlook doesn't support, is sufficient to complete a connection. An Outlook user who types an ID on the "Enter model name" screen must supply one that Outlook supports and that the gateway serves. The example that Outlook displays on that screen is a supported model.

The ID matters as well as the model behind it, because Outlook works out the family and version by reading the ID. This applies on Foundry direct (calls straight to a Microsoft Foundry resource) and on gateways that use the default `gateway_api_format: anthropic`. A supported model goes unrecognized there if it is published under a gateway alias that omits its Anthropic model ID, or under a Foundry deployment name other than the default. When no ID on the connection is acceptable, the model menu at the bottom of the chat pane doesn't appear.

A missing menu doesn't always stop messages. With nothing accepted to offer, Outlook usually addresses each message to `claude-opus-4-7`. If the gateway or Foundry resource serves Claude Opus 4.7 under that ID, the conversation proceeds without a menu. If it refuses the ID, the HTTP status it returns decides which error the chat pane shows.